**Q: I'm trying the self-hosted sandbox demos from anthropics/claude-quickstarts with an agent I built by hand. The session just stays in `running`. The container log says `tool 'repl' not owned by this runner` and then goes quiet. What did I miss?**

A: Your agent isn't pinned to the toolset the demos expect. It needs this setting:

```yaml
tools: [{type: agent_toolset_20260401}]
```

The agent file in each demo's `agents/` directory already pins it, but a hand-made agent may not. Look at what happens after the message. A pinned agent can still log the odd `repl` line and carry on, and that is fine. The missing pin is the cause when the line appears, the session sits in `running`, and nothing else happens.